**Q: A Zoom meeting has one meeting ID for everyone, so my Zoom App can treat breakout rooms as the same meeting and ignore them, right?**

No. According to the breakout room guide in the Zoom plugin, a partner-built Claude plugin in the `anthropics/knowledge-work-plugins` repository, each room gets its own meeting UUID when a meeting uses breakout rooms. A UUID is a unique identifier, and the one your app reads in the main room differs from the one it reads in a breakout room.

The guide draws two consequences from this. Your app needs to handle room transitions, meaning the moments when a user moves from one room to another. Syncing state between rooms is optional, so you add it if your app wants the rooms to share data.